Start one session after installing Claude Code and before importing any configuration. Until a session has been started, Claude Code hasn't fetched the feature flag that turns the import flow on, so the import can be reported as not yet available even to someone who has access to it. The sequence that fixes this is to launch `claude`, let the session finish loading, exit, and retry `claude import`.

```text
claude
claude import
```